**Installing the Prior Auth Review sample skill in Claude Code**

The Prior Auth Review sample skill is installed in Claude Code with two commands, run in this order:

```
/plugin marketplace add anthropics/healthcare
/plugin install prior-auth-review@healthcare
```

The first command adds the `anthropics/healthcare` marketplace, and the second installs `prior-auth-review@healthcare`. The skill digests prior authorization request packets and performs initial checks for a human reviewer to verify. Its README.md file should be reviewed before use.